**`setup_template_version` on External Storage**

`setup_template_version` is a string-or-null field of the `BetaExternalStorage` object in the Claude API's beta External Storage feature, which registers a bucket from the organization's own cloud account. It gives the version of Anthropic's setup template whose IAM role names the storage was found to use at activation. The field is null when no version was recorded, which is the case for storage that hasn't been activated yet and for storage that isn't on S3.